**Assigning custom roles to groups**

Custom roles on Claude Enterprise plans are assigned to groups, not directly to individual members. To make an assignment, go to Organization settings > Roles, click the role, select one or more groups in the groups selector, and click "Save role." Custom roles can also be assigned while creating or editing a group in Organization settings > Groups.